**ARM64 Docker images for the Long-Horizon Coding Agent Demo**

Docker images for Anthropic's Long-Horizon Coding Agent Demo, an archived project built for AWS re:Invent 2025, must target ARM64, because AWS Bedrock AgentCore runs on AWS Graviton. The onboarding guide gives this build command, where `<ECR_URI>` is the Amazon ECR registry address:

```bash
docker build --platform linux/arm64 -t <ECR_URI>:latest .
```

An x86_64 image appears to push without trouble and then silently fails to start in production.